The Anthropic Software Directory Terms authorize Anthropic to do three things with Software, such as an MCP server, Skill folder, plugin, or app, that someone submits to an Anthropic directory. Anthropic may review and test the Software in accordance with the terms. It may collect and use functional metadata about the Software to improve the Anthropic Services. It may also share that functional metadata with its users.